**Q: Quick check: for the `key` action in the Claude API's beta browser toolset, ordinary names like "Tab" and "Escape" work for special keys, correct?**

Correct. The beta Messages reference says the browser `key` action supports common key names, and it lists "Return", "Tab", "Escape" and "BackSpace" as examples of them. That list is introduced with the word "like", so the four names illustrate what is supported. These names belong to the action whose input type is `BetaBrowserKeyInput`, which also uses "+" to combine modifiers with a key and a space to sequence presses. The browser `hold_key` action, which holds a key down for a duration, uses the same key names.